**I'm new to this and trying to figure out what the Runpod plugin for Claude actually lets me do. Which parts of Runpod does it touch, and what tools does it use under the hood?**

The Runpod plugin in the Claude marketplace is built for running Runpod tasks, and its listing names four kinds of Runpod resources those tasks involve: pods, serverless, templates and volumes. It carries out that work with two tools, runpodctl and flash. The plugin packages these capabilities as Runpod's official agent skills together with an MCP server, and the marketplace marks it as Anthropic verified. If your work on Runpod falls into one of those four areas, the plugin is meant to handle it through runpodctl and flash.